# Worked Example: Building a Fixture That Imitates a Claude API Stream

Suppose a team calls the Claude API over raw HTTP, without an SDK, and wants a canned stream for its unit tests. The fixture should imitate a simple text reply consisting of the word "Hello".

**Step 1: choose the framing.** Over raw HTTP the streamed response arrives as Server-Sent Events (SSE). Every event needs an `event:` line with the event type and a `data:` line with JSON, and the JSON's `type` field repeats the name from the `event:` line.

**Step 2: lay out the sequence.** A simple text response has six stages: `message_start`, `content_block_start`, `content_block_delta`, `content_block_stop`, `message_delta`, and finally `message_stop`.

**Step 3: write the block events.** A content block is one piece of the reply, such as a run of text. All three block events identify their block by `index`. The opening event declares a text block whose text is still empty, and the word itself travels in a `delta` of type `text_delta`.

```
event: content_block_start
data: {"type":"content_block_start","index":0,"content_block":{"type":"text","text":""}}

event: content_block_delta
data: {"type":"content_block_delta","index":0,"delta":{"type":"text_delta","text":"Hello"}}

event: content_block_stop
data: {"type":"content_block_stop","index":0}
```

**Step 4: add the message-level update.** The two fields of `message_delta` sit at different depths. `stop_reason` is nested in `delta`, while `usage` is a sibling of `delta` at the top level of the event.

```
event: message_delta
data: {"type":"message_delta","delta":{"stop_reason":"end_turn"},"usage":{"output_tokens":12}}
```

**Step 5: state the assertions.** With `message_start` placed in front and `message_stop` behind, a correct parser fed this fixture should report the text "Hello" for block 0, the stop reason `end_turn`, and 12 output tokens. A fixture that put "Hello" into `content_block_start`, or `usage` inside `delta`, would test a shape that differs from the real stream.